**We're about to prototype with Claude's computer use beta on the Anthropic API. What exactly gets collected from the machine it runs on?**

When a user prompts it, computer use processes and collects screenshots from the computer's display, together with that user's Inputs and Outputs, meaning what is sent to Claude and what Claude returns. Anthropic will not collect any additional data from users' computer interface. Keep in mind that a screenshot shows what is on the display, so personal data visible there may be processed as part of it. These terms describe Anthropic's commercial products, and computer use is currently limited to commercial customers on the Anthropic API, where a developer must build and enable it.